**What changed for Remote Control in Claude Code 2.1.235 and 2.1.236?**

Each release made one change. In Claude Code 2.1.235, the `claude rc` command began applying the same enterprise-gateway availability check that interactive startup applies, so the two ways of starting are checked alike on that point. In Claude Code 2.1.236, Remote Control started marking a session as offline within seconds of it ending. That happens in either of two situations: when the CLI exits, or when the terminal it runs in is closed.